Someone rolling out Claude to both Windows computers and Macs can use the same product for both: Claude Desktop supports deployment on Windows and on macOS. The instructions are split by operating system rather than combined, so a mixed rollout draws on two Claude Help Center guides. "Deploy Claude Desktop for macOS" covers the Macs, while "Deploy Claude Desktop for Windows" covers the Windows machines.